A deputy general counsel is handed an analysis of a consultant who has been working for the company since spring. A warning sits at the top, and she wants to know why it is there and how far she can rely on the rest.

The analysis came from the worker-classification skill in the employment-legal plugin of Anthropic's claude-for-legal GitHub repository, which covers only proposed engagements. When a user says "proceed anyway" for an existing arrangement, the skill tells Claude to prepend a banner to every output of the skill for that session:

```
⚠️ SCOPE MISMATCH — OUT-OF-SCOPE USE
```

The banner goes on to state that the output is not a remediation plan, does not scope existing back-pay, penalty or payroll-tax exposure, and does not substitute for a reclassification-risk assessment. The consequential-action gate then requires an attorney's yes before the analysis is treated as reliable.